**`skillScanningEnabled` left Beta**

`skillScanningEnabled`, the Claude Desktop managed configuration key for skill scanning, stopped being marked Beta in v18.19841.1, released on 2026-12-01. The release changed the label and kept the key's default as it had been. An administrator who had never set `skillScanningEnabled` therefore got the same default value before and after updating to that version.